**System prompt text for working out calculations**

The instruction below is meant for applications that rely on number-only answers from Claude Opus 5.6:

```text
Before you give a number, work the calculation out step by step, in your thinking or with a tool, even when the user asks for the number only.
```

Added to the system prompt, it addresses occasional miscalculations at `low` or `medium` effort, which happen when the model skips steps. Anthropic's testing showed significantly fewer errors and only a very small increase in output tokens.